At a logistics company, contractor Ben works in a disposable VM whose Claude Code configuration is partly controlled by the IT department. He set the variable for unprompted deletes correctly and removed his own hooks and rules, but removals of his working directory still prompt.

`CLAUDE_CODE_EVEN_MORE_DANGEROUSLY_SKIP_PERMISSIONS` stays inactive until Claude Code has successfully read his managed settings sources. Until then, Bash `rm` and `rmdir` commands on critical paths get their usual prompt or denial.

The next step depends on the failure. Server-managed settings that keep failing to load and failed Windows registry queries are separate cases with their own troubleshooting. For any other read failure, Ben should ask whoever manages that settings source to fix it.

The variable applies in `bypassPermissions` mode on Claude Code v2.1.311 or later and lets `rm -rf ~` run unasked, so it suits only isolated environments he can afford to lose.